**Q: Does Claude compute P/E and returns as each peer's data arrives in the S&P Global earnings preview skill? I figured it would calculate on the fly.**

No. The earnings-preview-single skill in the S&P Global plugin (anthropics/financial-services repository) separates collection from calculation. During Phase 3, Competitor Analysis, Claude writes the raw prices, diluted EPS, market caps and consensus estimates to files in `/tmp/earnings-preview/`, and the skill's instruction at that point is "Do NOT calculate P/E or returns yet." Price-to-earnings ratios and stock returns are calculated later, in Phase 6 (Verification), which reads its inputs from the raw data files saved on disk.